During weekly planning calls, a school administrator spends most of the hour typing notes and keeps losing the thread of the discussion. He wants to take part properly and still leave with a record of what was decided.

Zoom AI Companion, Zoom's AI assistant, has two features aimed at this: Meeting Summaries and meeting next steps. According to Anthropic's case study on Zoom, Claude helps generate high-quality, automated recaps and next steps in both, so participants can stay fully engaged without worrying about note-taking. The case study says this lets employees focus on strategic discussion instead of documentation. Claude is one of several third-party models that Zoom uses under its federated approach, so the administrator's recap comes from an assistant built on more than one provider's models.